A sports apparel brand uses Claude Enterprise, and its cloud engineer has prepared a Google Cloud KMS key. The Primary Owner needs to know where in claude.ai to enter it.

This is a customer-managed encryption key (CMEK), which protects the organization's data with the brand's own key. An Owner or Primary Owner adds it as follows:

1. Open **Data and privacy** under **Organization settings** and find **Encryption keys**.
2. Click **Add key**, enter a **Display name** and select **Google Cloud KMS**.
3. Select the checkbox confirming that you have read the CMEK documentation, then click **Continue**.
4. Check that the key has the **Organization label** shown in the dialog box.
5. Paste the full resource name into **Key resource name** and click **Add**.

The name has this format:

```text
projects/<your-project-id>/locations/<region>/keyRings/<your-keyring-name>/cryptoKeys/<your-key-name>
```

Only one key can be added, it applies to the whole organization, and adding it can't be undone.